"Claude on call," Sachin Malhotra's article of August 18, 2026, reported that Anthropic's software engineers on average shipped 8x as much code per quarter as they did from 2021 to 2025. Malhotra said the company had kept the quality bar high, and he listed three controls: every PR has a named human owner, every change requires approval to merge, and every change goes through the same set of continuous integration (CI) gates.